"Building AI agents for financial services," Anthropic's article of October 30, 2025, tells teams to identify which actions will require human-in-the-loop authorization, meaning a person's approval. The need may arise from a risk perspective or from a regulatory one. For high-risk actions the article adds a second step: consider how the system can fail in a known safe state. That applies whether the system is agentic or otherwise.